**Claude works on my web app's front end for long stretches, and I can't review every change as it happens. How can it check its own UI work?**

Provide verification tools. The longer an autonomous task runs, the more Claude needs a way to confirm correctness without continuous human feedback. For user interface work, three options are helpful:

- the computer use tool
- the browser use tool
- a browser automation MCP server

Any of these lets Claude verify UI work itself instead of waiting for you to look at it. Plan for such a tool when you set up a task that will span multiple context windows.